**Q: I assume Anthropic's early access for new Claude models is basically a way to collect praise, and the model is already final. Right?**

Anthropic describes it differently. In its February 9, 2026 article about early testing of Claude Opus 4.6, the company said that early-access customers work with pre-production research models and that their honest assessments, covering what works and what doesn't, directly shape the version of the model it ultimately ships. Anthropic also acknowledged that not all of the feedback on Claude Opus 4.6 was glowing. By its account, the process works only because teams are as candid about what is not working as about what is, and because they know that their candor goes somewhere.